**Glossary: the identifiers behind a workspace-limited AWS KMS key on Claude Platform**

Anthropic's customer-managed encryption key (CMEK) setup on AWS has an optional step that narrows a key to particular workspaces. These terms come up when you take it.

**Workspace condition.** A condition added to the AWS KMS key policy that names the workspaces allowed to use the key.

**Compartment ID.** The value by which the key policy identifies an allowed workspace. There are two ways to read it for a workspace. The Get Workspace endpoint returns it in the `compartment_id` field. In the Claude Console, the Data retention page (https://platform.claude.com/data-controls/retention) shows it as **Compartment ID** under **Encryption key**, once the workspace is selected in the dropdown menu at the top.

**Compartment ID, Claude Enterprise.** A Claude Enterprise organization has exactly one. It is found in claude.ai: go to **Organization settings**, open the Data and privacy page (https://claude.ai/admin-settings/data-privacy-controls), and copy it from your key in the **Encryption keys** section.

**`kms:EncryptionContext:anthropic:compartment_uuid`.** The condition key whose array holds the compartment IDs. Its operator is `StringEqualsIfExists`.

**`kms:EncryptionContext:anthropic:org_uuid`.** The condition key that checks the organization, within the same `AllowAnthropicCMEKCrypto` policy statement. Its operator is plain `StringEquals`:

```json
"StringEquals": {
  "kms:EncryptionContext:anthropic:org_uuid": ["<ORGANIZATION_UUID>"]
}
```

**`<ORGANIZATION_UUID>`.** The placeholder in that check, to be replaced with your Anthropic organization ID.